**A reviewer left a comment on my pull request: "drop the `jq` step, `ant` handles this already." I assumed a CLI like that just prints whatever the Claude API sends back. What did they mean?**

Your reviewer is pointing at `--transform`, a query feature built into the `ant` CLI, Anthropic's command-line tool for the Claude API. A command such as `ant messages create` does print the full API object. A `--transform` query, however, picks out the response fields that you ask for. Since the selection happens inside `ant`, a second tool such as `jq` isn't needed for that job, and the pipe in your script can go. This is one of the CLI's advantages over calling the Claude API with `curl`.